An engineer at a climbing gym chain is writing a wiki page that lists each platform feature behind the route-setting agent, with its endpoints and published data terms. He has a blank row for the part that lets the agent sign in to the scheduling MCP server without a stored secret.

That part is workload authorization grants (WAG), a beta feature of Claude Managed Agents on the Claude API. Its HIPAA status is "not eligible." He can fill in the neighboring rows the same way, since that status applies to all Managed Agents sub-features and not to WAG alone.

For the endpoints column, the data-handling terms for workload authorization grants cover these three paths:

* `/v1/agents`
* `/v1/sessions`
* `/v1/environments`